**Add Workspace To Service Account and its mirror endpoint**

Add Workspace To Service Account, a beta organization method of the Claude API, is the mirror of the workspace-side call `POST /workspaces/{workspace_id}/service_accounts`. The difference lies in which object the URL names. This method is addressed from the service-account side:

```
POST /v1/organizations/service_accounts/{service_account_id}/workspaces
```

Here the service account appears in the path and the workspace is named in the request body. The membership it creates is the same one the workspace-side endpoint creates.